Drag-to-reorder for queued messages came to the Code tab of Claude Desktop in v1.18286.0, released on 2026-07-02. Users could drag messages waiting in the queue to change their order. The same release note extended Steer in the Code tab, which from that version worked for messages that include images.